**Making AI disclosure routine in an organization**

Researchers earn respect for a thorough methods section, and an organization can give the same recognition to a thorough account of how a tool such as Claude was used. It can also make that account routine by placing it in the templates and workflows people already follow, so it isn't added as an afterthought. Both steps help build a culture of diligence around the AI diligence statement, which serves as the "methods section" for an AI collaboration by explaining AI's part, the person's part, and the verification.